# Thinking and effort on a fallback credit retry

In Claude Platform's fallback credit beta, a refused request returns a token that a retry on a fallback model redeems. The `thinking` and `output_config` fields normally have to match between the two requests. Three exceptions loosen that rule, and they limit one another.

The first concerns effort. On the Claude API, Claude Platform on AWS and Microsoft Foundry, the retry may set a different top-level `output_config.effort`, add one or remove it. This freedom doesn't apply when the token came from a message thread, or when the retry must also leave out `thinking` or `output_config.task_budget`.

The second concerns values that the fallback model rejects. If the refused request sent `server-side-fallback-2026-07-01`, its token permits the retry to leave out a rejected `thinking`, `output_config.effort` or `output_config.task_budget`. The permitted action is deletion, not substitution. Tokens from other betas have no such allowance. Apart from effort and speed, a rejected setting means that no valid retry exists, so the request is sent again without the token.

The third concerns a refused request that had no `thinking` field. Its retry may state the setting explicitly:

```json
{"thinking": {"type": "disabled"}}
```

That option closes when the retry also leaves out a field under the second exception.

Separate from matching is what happens at run time when the retry continues a partial response. Thinking remains on only if that partial output ended with a server or MCP tool result. In every other case the fallback model picks up the text directly.